Sofia, a data analyst at a museum, has been pasting her API key straight into each notebook before calling Claude, and she would like a tidier way to load it.

The Claude Cookbook tutorial on Programmatic Tool Calling (November 24, 2025), which uses the Anthropic Python SDK 0.72 or later with `claude-sonnet-4-6`, keeps the key in a `.env` file:

```
ANTHROPIC_API_KEY=your_key_here
```

The Python code then loads the environment variables with `load_dotenv()` from `dotenv` and creates the client:

```python
from dotenv import load_dotenv
import anthropic

load_dotenv()
client = anthropic.Anthropic()
```

Sofia replaces `your_key_here` with her own Anthropic API key. As in the tutorial, `load_dotenv()` runs first, and `anthropic.Anthropic()` is then called with no arguments, so the key itself no longer appears in her notebook cells.